To save time, the developer of a wedding-toast writing site built the thinnest possible server route: take whatever the visitor's browser sent, attach the credential, and pass it along untouched. Calls now leave from the server, but the Claude API still handles them as browser traffic.

A request forwarded as it is keeps the browser's `Origin` header, and the Claude API treats it as a request from a browser. It then needs the `anthropic-dangerous-direct-browser-access: true` header, and it can be blocked by organization or workspace settings such as legacy zero data retention (Legacy ZDR) or HIPAA readiness.

The route should create a new request to the Claude API instead. It takes the visitor's input, builds its own request with the credential that the back end holds, and sends it with a server-side HTTP client, which normally adds no `Origin` header.